**Did the exemption take effect?**

A team that has finished setup after approval of its Enterprise Frontier Safeguards application (the program is in beta) can find out by trying the access directly. It needs an internal use organization, a workspace in it with Legacy zero data retention, and a supported Covered Model, meaning one of the models that require data retention. If a request with all three goes through, the data retention exemption is in place. Lacking the exemption, the same request is rejected with a data retention error, as is a request to any model outside the exemption's support.